Noor connects another MCP client to Claude Code by running `claude mcp serve`. One of her commands compiles for a long time without printing anything, and the client used to abort it as idle. She worked around that by wrapping the build in a loop that echoed dots.

Claude Code 2.1.271 (September 14, 2026) addressed this problem. In that release, `claude mcp serve` was improved so that a running tool call sends a progress update every 30 seconds. Clients can show that the call is still running, and idle timeouts don't abort a long command that prints nothing.

With that version installed, Noor can remove the echo loop and start the server as usual:

```
claude mcp serve
```

Running `claude --version` tells her whether her installation includes the change.